An automation engineer is writing the code that tells a paused Claude Managed Agents session that a person approved a shell command, and he is unsure which identifier to send. The approval is a `user.tool_confirmation` event, and its `tool_use_id` field takes an event id: the `sevt_...` id of the `agent.tool_use` event in which the agent asked to run the tool.

That id comes from the event that paused the session. When a tool needs approval, the session emits `session.status_idle` with this stop reason:

```
stop_reason: { type: "requires_action", event_ids: [...] }
```

The value for `tool_use_id` is taken from `stop_reason.event_ids`. The setup guide of the assistant-ui × Claude Managed Agents quickstart in anthropics/claude-quickstarts lists this among the details that tend to cost debugging time, stressing that the id is the event id.